**Worked example: an issue surfaces during a tabular review**

An in-house M&A lawyer is using the corporate-legal plugin from Anthropic's claude-for-legal repository to review a target company's contracts. She starts the `tabular-review` skill from its diligence template:

```
/corporate-legal:tabular-review --template ma-diligence
```

The skill's task is to build a grid with a row per document and a column per data point. Suppose that one contract's MAC (material adverse change) clause turns out to reference a specific earnings target.

That clause is an issue, and `tabular-review` is built to extract data points. Finding issues is the role of a separate skill, `diligence-issue-extraction`. The instructions therefore tell Claude to do two things: note the issue, and suggest running `diligence-issue-extraction` on that document. A poison pill revealed by an extraction would be handled the same way.

The lawyer chooses Excel output. Under the skill's safeguards, the file carries the work-product header, taken from the plugin's configuration, as its top row. The MAC cell, like every other cell, must hold either a citation to the source document or a flagged state such as `unclear` or `needs_review`. The closing summary has to state explicitly that verification is required.

She then opens the contract at the cited location and reads the clause herself. Each data column has a matching `Verified` column, blank by default, and she marks it for that cell. This column is what makes the verification state auditable: the deal team can see which entries a human has actually checked.